**`sc.read_visium` and spot QC in the scvi-tools skill**

`sc.read_visium("spaceranger_output/")` is the scanpy call that opens both spatial workflows, DestVI and resolVI, in the scvi-tools skill of Anthropic's bio-research plugin. Each workflow then computes quality control (QC) metrics in place, keeps only spots whose `n_genes_by_counts` exceeds 200, and copies `X` into a `counts` layer. The resolVI version names its object `adata`:

```python
adata = sc.read_visium("spaceranger_output/")

sc.pp.calculate_qc_metrics(adata, inplace=True)
adata = adata[adata.obs['n_genes_by_counts'] > 200].copy()

adata.layers["counts"] = adata.X.copy()
```